Starting from an empty C++ file, a freelance developer hired to build a Linux bot for a yoga studio's online classes wants to know what belongs at the very top before any session code. The complete bot example in the Zoom plugin's Video SDK for Linux architecture guide (partner-built plugin, repository anthropics/knowledge-work-plugins) opens with three headers and one macro:

```cpp
#include "zoom_video_sdk_api.h"
#include "zoom_video_sdk_interface.h"
#include "zoom_video_sdk_delegate_interface.h"

USING_ZOOM_VIDEO_SDK_NAMESPACE
```

The headers are `zoom_video_sdk_api.h`, `zoom_video_sdk_interface.h` and `zoom_video_sdk_delegate_interface.h`, and the macro `USING_ZOOM_VIDEO_SDK_NAMESPACE` follows them on its own line. After these lines the example declares its `BotDelegate` class, which derives from `IZoomVideoSDKDelegate` to receive SDK callbacks, and then its `main` function, which calls `CreateZoomVideoSDKObj()`. The developer can copy the four lines as the start of the file.